**A refused response shows `available_on_other_model`. Does that count as resumable?**

*It starts with "available", so my prefix match lets it through. Claude API, Resumable Messages beta.*

Replace the prefix match with an exact comparison. In Resumable Messages (beta header `resumption-2026-10-08`), the field `stop_details.resumption` tells you whether a paused turn can continue, and the value that means you can resume is `{"type": "available", "token": "..."}`. `available_on_other_model` is a separate type that appears at a refusal, and `unavailable` is the third type. More types can be added, so test for `available` itself. This Python check works on the response parsed as JSON:

```python
resumption = response["stop_details"].get("resumption") or {}
if resumption.get("type") == "available":
    token = resumption["token"]
```